**Q: How many Claude responses does one Wolfram Alpha lookup take?**

Two, for each question whose output appears in the Claude Cookbook recipe "Using the Wolfram Alpha LLM API as a tool with Claude" (published April 3, 2024). The recipe uses the Anthropic Python SDK, and its code sets the model to `claude-haiku-5-5`.

The stop reason is the value that says why a response ended. The first response ends with `tool_use`: Claude is asking for the `wolfram_alpha` tool and hasn't answered yet. Your code then queries Wolfram Alpha and passes the result back. The second response ends with `end_turn` and holds the final text.

For "Calculate the square root of 1764." the run printed:

```
Initial Response:
Stop Reason: tool_use

Response:
Stop Reason: end_turn
Content: [ContentBlock(text='So the square root of 1764 is 42.', type='text')]
```